The Connectors page in Claude's settings lists the connectors a user has configured, including Custom Connectors to remote MCP servers (Model Context Protocol servers hosted on the internet). Users are advised to review their connectors regularly and remove any that they no longer use. Doing so serves two ends: the workspace stays organized, and it stays secure. The page is reached by opening Settings in Claude Desktop or the browser and clicking "Connectors" in the sidebar.